**Timeline of a Zoom Video SDK app on Windows**

This outline traces an app from source code to session events, as laid out in the "SDK Architecture Pattern" guide of the partner-built Zoom plugin in anthropics/knowledge-work-plugins.

**While writing the code.** The SDK reports events by the observer pattern, so the app defines a delegate class, here `MyDelegate`, derived from `IZoomVideoSDKDelegate`. All 80+ methods need an implementation, and unused ones stay empty, as in `void onError(ZoomVideoSDKErrors errorCode, int detailErrorCode) override {}`.

**At launch.** The app obtains the root singleton. Everything else lives in a tree of singleton objects under it, which the guide says a developer navigates to instead of constructing.

```cpp
IZoomVideoSDK* sdk = CreateZoomVideoSDKObj();
```

**Before joining.** The delegate is registered first, and initialization follows with the Zoom domain and heap memory mode for video raw data.

```cpp
sdk->addListener(new MyDelegate());

ZoomVideoSDKInitParams initParams;
initParams.domain = L"https://zoom.us";
initParams.videoRawDataMemoryMode = ZoomVideoSDKRawDataMemoryModeHeap;
sdk->initialize(initParams);
```

**Joining.** The third call in the guide's sequence, after `addListener` and `initialize`, is `sdk->joinSession(context)`. The session lifecycle callback `onSessionJoin` tells the delegate that the app has joined.

**During the session.** User events arrive through `onUserJoin`, `onUserLeave` and `onUserVideoStatusChanged`. Chat messages come through `onChatNewMessageNotify`, where `msg->getContent()` yields the text. Screen share changes use `onUserShareStatusChanged`, audio changes use `onUserAudioStatusChanged`, and errors are delivered to `onError` with an error code and a detail code.

**On leaving.** The other lifecycle callback, `onSessionLeave`, marks that the app has left the session.